A conversation designer worries that an automated helper will sound cold to a shop owner who writes in while frustrated about slow sales. She wonders whether tone ever decides which model a company adopts. It weighed heavily for Grab, the Southeast Asian super-app, when it chose Claude for its Merchant AI Assistant, the tool that gives business advice to Grab's merchant partners. According to Anthropic's case study, Claude's ability to maintain an authentic and empathetic human tone when engaging with Grab's wide range of users was especially important in that choice. The range is broad, since Grab's merchant network extends from small merchants to large retail chains across multiple countries. The case study refers to Claude models generally and does not identify the version that Grab assessed for tone.